Hold back all traffic, including a quick test call, until the customer's key is attached. This rule applies on Claude Platform when a customer with Enterprise Frontier Safeguards (EFS) uses a key and your requests for that customer run through a workspace bound to their user profile. Such a workspace belongs to a single customer's profile and is called a linked workspace.